A greenhouse-monitoring app on Cloud Run asks Google for identity tokens for two purposes: calling an internal irrigation service and calling the Claude API for daily crop summaries. Both come from the same service account, and the developer doesn't want a token meant for the irrigation service to unlock Claude.

The `audience` field handles this. In Workload Identity Federation (WIF), the federation rule decides which Google-signed tokens Anthropic exchanges for a Claude API access token. Setting `audience` in the rule's `match` block to the exact value requested from the metadata server makes the rule reject tokens issued for other consumers. The app requests:

```text
GET http://metadata.google.internal/computeMetadata/v1/instance/service-accounts/default/identity?audience=https://api.anthropic.com&format=full
Metadata-Flavor: Google
```

The rule then sets `"audience": "https://api.anthropic.com"`, next to an exact `claims.sub` and a `claims.email`. Decoding the token and checking that `aud` reads `https://api.anthropic.com` confirms the two sides agree.